Searching millions of documents is a lawyer's research problem, and grasping the technical intricacies of a novel invention resembles a developer reasoning through a complex system. AI helps with each of these tasks on its own: it cuts countless hours from legal research and supports developers working through technical complexity. The claim that patent law alone requires both simultaneously comes from the description of "Where code meets court: AI at the legal-technical frontier," a session at Code w/ Claude 2026.